**Server-side compaction, context editing and simple compaction as replacements**

Server-side compaction or context editing, where the product can use them, is one alternative to client-side keep-tail or background compaction on Claude models with preserved thinking, such as Claude Fable 5.1. The check compares the conversation as the application sent it, so the API's own threshold compaction and context editing never count as edits. Simple compaction is the other alternative. It sends the summary plus the new turn and replays nothing older, unlike keep-tail compaction, which keeps recent turns verbatim, or background compaction, which swaps a summary in later.